On her first day with a meeting-bot project, junior developer Oksana has an empty folder and needs to know where Zoom's headers and libraries go.

The meeting-sdk/linux skill in the partner-built Zoom plugin (GitHub repository anthropics/knowledge-work-plugins) describes the setup for the Zoom Meeting SDK for Linux, a C++ library for headless meeting bots. She downloads `zoom-meeting-sdk-linux_x86_64-{version}.tar` from marketplace.zoom.us, extracts it, and arranges the files:

```bash
tar xzf zoom-meeting-sdk-linux_x86_64-{version}.tar

mkdir -p demo/include/h demo/lib/zoom_meeting_sdk
cp -r h/* demo/include/h/
cp lib*.so demo/lib/zoom_meeting_sdk/
cp -r qt_libs demo/lib/zoom_meeting_sdk/
cp translation.json demo/lib/zoom_meeting_sdk/json/

cd demo/lib/zoom_meeting_sdk && ln -s libmeetingsdk.so libmeetingsdk.so.1
```

The headers land in `demo/include/h/`. The `lib*.so` files and `qt_libs` go into `demo/lib/zoom_meeting_sdk/`, and `translation.json` goes into that directory's `json/` folder. The last line matters, since the skill marks the symlink from `libmeetingsdk.so.1` to `libmeetingsdk.so` as required.